**How do I know whether our Claude Enterprise MCP tunnel counts as "research preview", and does it matter for fixing a wrong domain or ID?**

Look at the tunnel's page in claude.ai. Any one of three signs marks it as a research preview tunnel: a **Beta** badge, a **Beta token**, or the absence of a **Connect tokens** section.

It matters because the steps for correcting a stored domain or ID cover a research preview tunnel only when it runs release 3.0.0 or later. If yours is on an older release, don't attempt them. Either follow the procedure for upgrading from research preview or get in touch with your Anthropic account team. An Owner or Primary Owner can reach the page from **Organization settings > Tunnels**.